Hana administers software for a nonprofit. A program lead has asked to add a polling plugin to Claude, and Hana wants to see exactly which operations it exposes before she writes a short guide for colleagues.

The plugin is Polly, and its Claude marketplace listing names twelve tools:

```
cancel_draft
close_polly
create_polly
draft_polly
get_draft
get_polly
get_polly_results
list_pollys
reopen_polly
search_templates
send_reminder
update_polly
```

Three names mention drafts: `draft_polly`, `get_draft` and `cancel_draft`. Seven others contain the product's name: `create_polly`, `get_polly`, `update_polly`, `close_polly`, `reopen_polly`, `list_pollys` and `get_polly_results`. The remaining two are `search_templates` and `send_reminder`. When Hana copies the names into her guide, she should keep the spelling `list_pollys` as Polly lists it.